When someone leaves the architecture studio where Lena handles people operations, the steps live in three colleagues' heads, and nobody has written down who does what. She wants the routine on paper. The `/process-doc` command in the Operations plugin from anthropics/knowledge-work-plugins documents a business process as flowcharts, RACI matrices, SOPs and runbooks. The plugin's README uses her exact case as its example:

```
/process-doc employee offboarding
```

The words after the command name the process. Lena then describes the process or walks Claude through it, and she gets a complete SOP with a flowchart, a RACI matrix and step-by-step procedures. Her description is enough input for the command to work standalone. If a knowledge base is connected, process documentation is "supercharged" with the existing docs held there.